An expert network call during due diligence can be built around five topics: the target company's market positioning, the secular trends behind its space, its strongest competitors and the reasons for their strength, the risks that an investor ought to know about, and what the expert would examine most carefully as a hypothetical buyer of the business. This list of suggested questions belongs to dd-meeting-prep, Anthropic's diligence meeting skill in the anthropics/financial-services GitHub repository.